# Incident review: a `400` while marking a replacement user profile for ZDR

**Background.** A team offers zero data retention (ZDR) to end customers through the Claude API. Each eligible end customer carries a mark on their user profile: `efs_edc_20261119` in `policy_attestations`, set with the `platform-efs-attestation-2026-11-05` beta and naming a version (`elst_` ID) of Anthropic's eligibility list.

**What happened.** The team had to replace one end customer's user profile. Its script called `POST /v1/user_profiles/{id}` for the new profile with an `elst_` ID stored long ago, and received a `400`.

**Cause.** Anthropic had retired that version, and marking with a retired version's ID returns a `400` error. The team had never checked for list changes.

**Fix.** The team repeated the first request of the API list download, saw an ID different from its own, and downloaded the new file. It matched the end customer against this newest version and marked the profile with the new ID. Only then did it begin sending the new profile's ID on requests, since a replacement must be marked before its ID is sent.

**Follow-up**

- Compare version IDs to detect changes. Anthropic can add or remove companies, each change is a new version, and the new file is for end customers not yet marked.
- Treat replacement as an exception. A user profile shouldn't change, and if it must, no more than once in any 30-day period.
- Keep removal from the list in perspective. An end customer who was eligible when first served with ZDR stays eligible after coming off the list, unless Anthropic says otherwise. For Claude Opus 5.6, the end customer must be eligible when first served with ZDR on or after February 1, 2027.